**Q: I applied `vaults/team.yaml` and the vault came out empty. Did `ant apply` miss something?**

An empty vault is the expected result. Anthropic's `ant apply` manages a Claude Managed Agents vault as a container only. The file holds `display_name` and, optionally, metadata, and it creates and renames the vault. A credential never belongs in it.

Add credentials separately with `ant beta:vaults:credentials create` or through an SDK. `ant apply` never reads or diffs them, so they will not appear in any plan.

Take care once the vault is filled: removing it with `ant apply --prune` archives the vault, and archiving purges its secrets.